The grading method is the part of a Claude app eval that converts the app's output for each input into a score or a pass/fail result. It should fit the shape of that output. The deciding question is whether the output space is constrained, as with a number, a label from a closed set or structured data, or open-ended, as with free-form prose that has many valid phrasings.